**First check on an existing SPIRE Server**

An operator who already runs SPIRE and wants its workloads to reach the Claude API should confirm that issued tokens carry an issuer. Anthropic requires the `iss` claim, which the JWT-SVID spec (SPIFFE's signed JWT identity format) does not mandate. For `discovery`-mode Workload Identity Federation, the value must be the OIDC Discovery Provider's public URL. The place to look is `jwt_issuer` in `server.conf`, shown in this partial config with the trust domain and a five-minute default token lifetime:

```text
server {
    trust_domain         = "prod.example.com"
    jwt_issuer           = "https://oidc-discovery.prod.example.com"
    default_jwt_svid_ttl = "5m"
    # ...
}
```